# Pairing session: reading an EFS workspace request before it is sent

Two engineers at a company built on Claude Platform were about to create a workspace through the Admin API. It was for a customer who holds their own Enterprise Frontier Safeguards (EFS) bucket in Google Cloud Storage.

**Priya:** Which credential are you using?

**Tomas:** One that can attach storage. The create request needs that.

**Priya:** Walk me through the fields.

**Tomas:** `user_profile_id` holds the customer's user profile ID, which links the workspace to them. `safeguards_storage` and `transcripts_storage` both point to the bucket we registered for them.

**Priya:** The same bucket twice?

**Tomas:** Yes, it goes in both. The Claude Console dialog works the same way, with their bucket chosen for both storage settings. From the first successful attach, that bucket is tied to our Anthropic organization.

**Priya:** I don't see `external_key_id`.

**Tomas:** They chose not to bring an encryption key, and it's optional. The field is only set when a key was registered. If they had one, I'd check it twice, because attaching a key is permanent. Anthropic's record of it can't be deleted, even if we archive the workspace and delete the user profile.

**Priya:** If this customer leaves, can we hand the workspace to the next one?

**Tomas:** No. The customer on a workspace can't be changed or removed. Reusing the workspace and its user profile would send the newcomer's safety data to this customer's bucket, and to their key if they had one.

**Priya:** Last check. This is a beta, so did we talk to our Anthropic account team before attaching their bucket?

**Tomas:** We did. The attach can affect whether Transcripts and Safety Cases arrive in our organization's buckets, our own included.